**Requires review** is a value of the **Publishing** setting that an Owner chooses for a Claude Team or Enterprise organization. Under it, a member who selects **Publish to org** submits the plugin for review and proposes how it installs for members. The three choices are **Available to install**, **Installed by default**, and **Required**. The proposal isn't final: the reviewer sees it and can change it before approving.